**Q: Which secrets does a Claude Platform MCP tunnel involve, when do I replace them, and how should I store them?**

Two credentials need rotation in an MCP tunnel deployment (research preview on Claude Platform): the server certificate and the tunnel token. Replace both on a regular schedule. If you suspect either has been compromised, don't wait for the next scheduled date; rotate immediately.

Storage is a separate duty. The tunnel's private keys and its tunnel tokens should be protected at rest, and the standard to apply is your own organization's secrets-management practice. Whatever rules already govern how your team stores and guards secrets should extend to these keys and tokens too.